How does a Playwright script find its browser when Chromium is absent from `PATH`? In `cloud` environments of Claude Managed Agents (beta), the agent configures nothing, provided it uses the pre-installed Playwright packages, which on the Python side belong to the `python3` interpreter. Chromium's location is `/opt/pw-browsers/chromium`, and the sandbox tells Playwright where to look through an environment variable that it sets itself:

```
PLAYWRIGHT_BROWSERS_PATH=/opt/pw-browsers
```